# Moments in a session's life: open points of the openshell-policy quickstart

Anthropic's openshell-policy quickstart, in the claude-quickstarts repository, serves Claude Managed Agents work items on a self-hosted machine. A poller passes each item to `on-work.sh`, and a worker runs in an NVIDIA OpenShell sandbox whose policy has been proved inside a ceiling, the signed maximum of network access. The quickstart's ARCHITECTURE.md notes a weakness at each of these moments.

**A work item arrives.** To obtain the session token, the host decodes the work secret, whose format is not documented. An organization that issues no per-session secret sees all of its work items refused.

**The worker is running and the item is delivered again.** The per-session lock in `on-work.sh` is held for the worker's whole life. A second delivery for the live session therefore blocks its poller, which gives up after as long as 300 seconds.

**Something changes between work items.** A person approves a rule by hand, the ceiling is narrowed, or a gateway setting is altered. This drift goes unnoticed until the session's next work item. The document points out that the reviewer loop already lists every sandbox, so it could prove each one whose policy revision changed and stop those outside the ceiling.

**The dispatcher is stopped mid-turn.** `on-work.sh` stops the sandbox, and the worker dies without running its own shutdown. The session may remain parked on its tool call until someone runs `agentpolicy resume --session`. The suggested improvement is to signal `ant` inside the sandbox beforehand so that it can hand the work item back.